A support manager can't see why two models that score almost the same on a single step should finish whole jobs at very different rates. Anthropic's case study on Tasklet, a business automation startup built on Claude, explains it through the number of steps involved. A Tasklet agent might make dozens or hundreds of tool calls to complete a single task. A tool call is one action in another system, and the examples given are reading an email, looking up a contact in a CRM, drafting a reply, checking a calendar and updating a spreadsheet. Across that many steps, the difference compounds: a small reliability gap at each step becomes a large success-rate gap over the full workflow. The case study offers this as the reason that sustained quality over many iterations mattered in Tasklet's model choice.